Knowing only a user's `sub` from an ID token, a developer can still end that person's sign-in connection with an OAuth app in the Sign in with Claude beta. The `sub` leads to the user's latest **Connection ID** on the **User events** tab in the Claude Console, and that ID leads to a row on the **Overview** tab. If the search turns up no ID, the developer asks the user to do it on claude.ai. Otherwise the row's menu holds the irreversible step, **Unlink**, which needs a confirmation.